# Self-test: is this PHI protected under Claude API HIPAA readiness?

Assume an organization with HIPAA readiness enabled and a signed Business Associate Agreement (BAA) with Anthropic. PHI stands for protected health information.

**1. A PDF is attached to a message, and its file name contains a patient's name and condition. Where is the PHI?**
Potentially in both the file and the name. PHI includes any individually identifiable health information, and on the Claude API it typically shows up in prompts and responses, in attached images and PDFs, and in file names or metadata tied to message content.

**2. A tool with `strict: true` lists patient names as `enum` values. Is that acceptable?**
No. For strict tools and for structured outputs, JSON schemas are compiled into grammars that are cached separately, without the PHI protections given to prompts and responses. The ban also reaches property names, `const` values, and `pattern` regular expressions. Move patient-specific details into message content, where HIPAA safeguards protect them.

**3. The application forwards Claude's answer to an external service. Does HIPAA readiness follow the data?**
It does not. Data processed by third-party tools or services connected to the application is excluded.

**4. The team moves traffic to Claude Models on Google Cloud (Google managed). Still covered?**
Not by Anthropic's HIPAA readiness. That platform and Amazon Bedrock are partner-operated, so consult their compliance documentation.

**5. A feature the team wants is in beta. Can it carry PHI?**
Generally the BAA doesn't cover it, unless the feature eligibility table in Anthropic's API and data retention documentation explicitly lists it as eligible.

**6. Which retention cases remain outside HIPAA readiness?**
Flagged content and legal holds.